Matching a Claude API problem to a workflow in the claude-api skill starts with naming the problem. Slow responses, where spend is not the limit, call for `latency-optimize`. A review confined to prompts, skills and tool descriptions calls for `prompt-audit`. A bill that needs lowering across request shape, caching, loop structure, output, batching, effort and model calls for `cost-optimize`, which already includes the prompt audit under input hygiene.